An article can be reduced by Claude to JSON holding its author, topics, a summary and two scores. The scores use different types and scales: `coherence` is an integer from 0 to 100 inclusive, while `persuasion` is a number from 0.0 to 1.0 inclusive. `author` and `summary` are strings, and `topics` is an array of strings, declared in Python as:

```python
"topics": {
    "type": "array",
    "items": {"type": "string"},
    "description": 'Array of topics, e.g. ["tech", "politics"]. Should be as specific as possible, and can overlap.',
},
```

These are the properties of `print_summary`, a tool from the April 2024 Claude Cookbook recipe on JSON extraction, whose result is displayed with `json.dumps(json_summary, indent=2)`.